**Q: What fields does a column definition need in a tabular-review schema?**

In the tabular-review skill of the corporate-legal plugin (Anthropic's claude-for-legal repository), each column has a stable `id`, a human `label`, a `type` and a `prompt`. The `type` constrains the answer format, and the `prompt` is the question a reviewer reading the document would ask. Columns of type `classify`, which return one value from a fixed list, also carry an `options` list. The date column below comes from the skill's example M&A diligence schema, and it has no `options` because it is not a `classify` column:

```yaml
    - id: effective_date
      label: "Effective Date"
      type: date
      prompt: "When did the agreement become effective?"
```